**Q: I figured Claude 101 was just a "type hello into the box" intro. I've already sent plenty of messages, so does it go any further than that?**

It does go further. Claude 101, on Claude Academy, teaches you to collaborate with Claude on work you care about, and it spans the whole path from your first message to a result you're ready to share. The opening message is where it begins, while the endpoint is finished work that you'd hand to someone else. You'll find Claude 101 under "Start here" in the "Claude for personal use" collection.